**Chatty question, sorry: I resumed a turn that got cut off mid-block using the Anthropic Ruby SDK's resumption beta, and I noticed events with output I'd already seen. Is that a bug? Will my users see duplicate text?**

That repetition is expected. In `client.beta.messages.stream`, with `resumption` enabled and the `resumption-2026-10-08` beta, a response can stop in the middle of a block. When you resume the turn, the response repeats the output of that block. The events for the repeated output are marked: they have `replayed` set to `true`.

Whether duplicates show up depends on how you read the stream. `stream.text`, which iterates over the text deltas, skips the replayed events for you. If you handle events yourself with `stream.each`, use the `replayed` flag to recognize repeated output and skip what you have already displayed.